Task budgets give a model an explicit budget on the Claude API. They are in beta, and they work only with models that support them. They differ from context awareness tags, which the API injects automatically to report context window capacity and which go to Claude Sonnet 4.5 and Claude Haiku 4.5 alone. Every other model receives no such tags.